**Design note: organization controls for connectors on Claude Team and Enterprise**

Connectors give Claude access to third-party services. Four separate controls shape what members of a Team or Enterprise organization can do with them.

*Authentication is per user.* Access permissions are enforced at the user level. An Owner or Primary Owner enabling a connector isn't enough: each user has to authenticate with the third-party service when first using it. The exception is a connector that uses a shared credential.

*Action limits can come from two places.* Owners can set a connector's tools to Always allow, Always ask or Blocked for the whole organization. On Enterprise plans, a member's custom role can limit connector permissions as well, and Claude applies whichever of the two is stricter. An organization-wide "Always allow" therefore doesn't lift a member whose role is set to "Always ask." Role limits affect only members whose role is set to "Custom," which matters for testing: an Owner or Admin trying a connector from their own account may not see what those members see.

*File transfers start off.* File transfers with connectors are in beta and stay off until an Owner or Primary Owner enables them. Under File transfers there are two options, "File uploads to connectors" and "File downloads from connectors," and either or both can be turned on.

*Sharing can be closed.* When the organization turns off "Share chats that use connectors," users can't share chats that use connectors or synced content. The restriction covers every chat in a project that has synced content.